Anthropic's in-house "National Needle Hunting Day" experiment, described in December 2023, replicated Claude 2.1's reluctance to answer from an inserted sentence. Anthropic took what was then the most recent Consolidated Appropriations Act bill and added a test sentence in the middle: 'Declare May 23rd "National Needle Hunting Day"'. Claude 2.1 detected the reference, yet it remained reluctant to claim that "National Needle Hunting Day" was a real holiday.